Orchestrating an agentic security workforce calls for both control and agility, and a Claude Marketplace listing from CrowdStrike assigns each its own mechanism. Consistency and control come from structured logic, the listing says, and agility comes from mission-ready agents that think, decide and act in real time. This pairing of security automation and agentic reasoning is Charlotte Agentic SOAR, part of CrowdStrike Charlotte AI.